**Q: Checking my reading: in the Anthropic Rust SDK's docs, "response" and "reply" aren't synonyms, and neither are "rejects" and "refusal". Correct?**

Correct. The CLAUDE.md of anthropics/anthropic-sdk-rust sets the rule "One word for one thing". A *response* answers an HTTP request, and a *reply* is the model's message. The API *rejects* a request, whereas a *refusal* comes from the model.

Two more distinctions are fixed the same way. A *call* covers all its *attempts*, so one call may include several of them. A field is described as *missing* or as one that *has the wrong type*. The file also tells contributors to write *directory*, *symlink*, *platform*, *supports* and *queued*.